**Where unnamed plugin activity ends up**

Sometimes a client reports plugin activity to Anthropic's organization analytics without saying which plugin was involved. The beta Claude API endpoint `GET /v1/organizations/analytics/plugins` still counts that activity, whichever surface it came from, by pooling it into one aggregate row. An organization's in-house plugin may therefore have part of its usage under its real name and part in the pooled row. That pooled row carries the `plugin_name` value `third-party`, and it should be read as a bucket, not as a plugin.